**I was taught never to match on error strings. Which error code identifies the Claude API's thinking prefix check failure?**

None does, so this error is an exception to that advice. The type won't help, because all 400 errors share `invalid_request_error`, and this one carries no `error.details.error_code`. Your code has to look at the `message` field.

A full message looks like this:

```text
messages.1.content.0: Invalid `signature` in `thinking` block. The block is bound to a different conversation. Remove the block, or set `thinking.block_binding.prefix_mismatch_behavior` to "drop_block".
```

Test only for the phrase "The block is bound to a different conversation". Everything else in the message can change, including any sentence that names what differed, so leave it out of your match.